**Q: I planned to put `Authorization` and `Content-Length` in my upload target's headers, plus a custom `traceId` field on the target. Any problem?**

Yes, all three break the rules. A target is the object in your MCP server's response that says where Claude sends or gets one file, under the experimental `io.modelcontextprotocol/files` extension for Claude connectors. Headers that Claude refuses in a target include `Authorization`, `Cookie`, `Host`, `Content-Length`, `Date`, and `User-Agent`. The `headers` field should list only what your storage needs, with each name appearing once.

Drop `traceId` too, because a target can't have fields that the extension doesn't define. While you're there, check the URL: percent-encode spaces and other characters that a URL's query can't contain, and leave out `#`. These rules apply to both upload and download targets.